An administrator's script looks for each member's Cowork artifacts and project files in one fixed location, and on several computers it finds nothing.

The location it needs is the Cowork files folder, where Cowork in Claude Desktop keeps artifacts, scheduled tasks, and project files. The default path is `~/Claude`, and on Windows `~` means `%USERPROFILE%`. The path isn't the same everywhere, though: members can change the folder, and some computers use `~/Documents/Claude`.

To find the real path on a given computer, open Claude Desktop, go to **Settings > Cowork**, and read the path under **Cowork files**. This matters for organizations running Cowork (local mode), the sessions that run on the member's own computer, under the HIPAA configuration, because Claude Desktop doesn't delete this folder automatically.